**Measuring what Claude costs: outcomes before tokens**

Anthropic published "A guide to cost visibility and control in Claude" on August 4, 2026, to explain how IT admins can see and manage what Claude costs. The guide recommends measuring AI's cost-per-outcome instead of token consumption as the primary metric of value.

Two questions frame the evaluation of a project. The first asks what the work would have cost without AI, whether in resources, in time, or in never attempting the project at all. Anthropic says this answer is specific to each business and that no vendor can measure it. The second asks whether the task is hard, requiring judgment and reasoning, or just large, meaning a high volume of straightforward work. That question can be addressed by matching the model to the work.

A mismatch can waste money in either direction, according to the guide. When a less expensive model is assigned complex reasoning, the finished task often ends up more expensive, because the model burns tokens on retries and needs more human correction. When a frontier model is put on basic document processing, the organization pays for capabilities the task never uses.

The August 2026 guide matched Claude's model family to kinds of work as follows:

- Fable for the hardest problems
- Opus for long-horizon work and coding
- Sonnet for everyday work and analysis
- Haiku for high-volume and routine tasks

Many organizations use several of these models, Anthropic said, often on the same project. Its hypothetical illustration is an insurance company in which a frontier model helps an adjuster evaluate a complex commercial claim while Haiku tags and triages the documents feeding into it.